Unless you set them, `store.listen_database_url` and `store.migrate_database_url` both take the value of `store.database_url`, the PostgreSQL connection string of a self-hosted Claude Managed Agents server. The first is for the one connection on which the server listens for notifications. The second is for the server's `migrate` command. A connection pooler in transaction mode can carry neither connection. Their variables are `CMA_STORE__LISTEN_DATABASE_URL` and `CMA_STORE__MIGRATE_DATABASE_URL`, and both settings apply only with `store.backend: postgres`.